A registry abstractor has pulled diagnoses from forty notes, and "atrial fibrillation" appears in many of them. He needs standard codes attached, and one of his coding systems has no lookup tool connected.

A `terminology` check handles this in the clinical-note-extract skill from the healthcare plugin of Anthropic's anthropics/healthcare repository. The check's `via` names the coding lookup to use. During validation, the skill dedupes `(check.via, value)` pairs across all records, so a repeated diagnosis is looked up once per `via`. Each pair goes to whatever connector answers to that `via`, and the field gains:

```
{code, code_status, display}
```

Where no connector exists for a `via`, the field gets `code_status: "unvalidated"` and the gap is named in the report. Extraction still proceeds, and the abstractor learns which codes remain unconfirmed.